Before launch, a QA engineer named Henrik tests the recovery path of a board-game rules assistant. He runs one sample question about load balancers, sees a clean result, and is about to sign off. The app streams from the Claude Messages API and, after a break, sends the saved text and asks Claude to continue. That method works for text only, on Claude 4.6 and later models.

One sample is thin coverage, because on these models the resumed text can sometimes repeat a phrase. The resume logic is worth testing with the kinds of questions players actually ask. In the Python SDK, Henrik can force a break inside the `stream.text_stream` loop, where `partial` collects the text and `Interrupted` is the app's own exception class:

```python
if len(partial) > 300:
    raise Interrupted("on purpose")
```

He reads each joined reply for repeated wording around the seam, then removes those two lines from the app.